Where a workload's environment has no secure place for a client secret, the secret option for authenticating an Okta service app is ruled out in Claude API Workload Identity Federation. The keyless route avoids a stored shared secret: the workload's public JSON Web Key (JWK) is registered in Okta, and the app's client authentication is set to **Public key / Private key**. The method behind that setting is `private_key_jwt`.